**`pause_turn` in the TypeScript tool runner: treat as failure, or let it through?**

Let it through. Starting with `@anthropic-ai/sdk` version 0.121.0, the tool runner (`client.beta.messages.toolRunner`) resumes a turn that ended with the `pause_turn` stop reason on its own, so on that release or later you write no continuation logic. Confirm which version you have installed, because the automatic resume begins at 0.121.0.

For a streaming loop, make sure your own `stop_reason` checks don't abort on it. When a Claude turn includes a tool call, `pause_turn` and `tool_use` are the two values that allow the loop to continue:

```typescript
const message = await messageStream.finalMessage(); // one runner turn
const hasToolUse = message.content.some((b) => b.type === "tool_use");
if (hasToolUse && message.stop_reason !== "tool_use" && message.stop_reason !== "pause_turn") break;
```